In the Claude Messages API, the number assigned to `budget_tokens` configures manual extended thinking, the legacy mechanism written `thinking: {"type": "enabled", "budget_tokens": N}`. N is a target for the tokens Claude spends thinking, so it is not enforced as a strict cap. It counts the full thinking, not the summary that the response returns. N must stay below the request's `max_tokens` so the response has room, with one exception: requests that use interleaved thinking. Claude 4.7 and later models reject this mechanism with a 400 error.

```json
{
  "model": "claude-sonnet-4-6",
  "max_tokens": 16000,
  "thinking": {"type": "enabled", "budget_tokens": 10000},
  "messages": [{"role": "user", "content": "Review this migration plan."}]
}
```